**When a skill is uploaded as a zip file**

A zip file is the form a finished skill takes on one of Claude's surfaces. Someone who has written a SKILL.md file, the document holding a skill's name, description and step-by-step instructions, and has added any supporting scripts or reference files uploads the skill as a zip. According to Anthropic's article "Building agents with Agent Skills," this is how a custom Agent Skill is installed in claude.ai.